A construction software company writes a Go service that onboards Claude into a new Slack channel for each building project and adjusts it later. The developer is deciding where the configuration payload has to be present.

In the Claude Tag API (beta, Claude Enterprise organizations only), configuration travels in a `settings` object, named `Settings` in the Go and C# SDKs. The three operations treat it differently:

* Update Slack Channel requires it.
* Update Slack Workspace requires it.
* Set Up Slack Channel accepts it but doesn't need it.

The onboarding step can thus set up a project channel with or without `Settings`. Each later update has to include the object, though the individual settings in it are optional. In JSON, a minimal update looks like this:

```json
{"settings": {"enabled": true}}
```